"Our most intelligent model yet" was how Anthropic described the model that it released on June 20, 2024. Developers could reach it through the Claude API, through Amazon Bedrock, and through Vertex AI. The description applied to Anthropic's models as of that release, and the model was Claude Sonnet 3.5.